`"Conversation Topic 3"` shows up in a response even though the schema's list contains only `"Conversation topic 3"`. On Claude Haiku 5.5, Claude Fable 5.2 and the rest of the 5.5-and-earlier models (Claude Mythos Preview among them), this can happen in a JSON output or in strict tool use. The changed letter is usually the first one in a word that comes after a space, and the response completes as normal, without an error or a distinct `stop_reason`. The cause is that structured outputs on these models leave the capitalization of string `enum` and `const` values unguaranteed.